A midwifery trainer asks whether women who come for pregnancy checkups also have medical staff at the birth, and how anyone would spot a shortfall across several clinics. A dashboard that the International Rescue Committee (IRC) built with Claude Enterprise surfaced such a gap, which no one had seen across facilities before. From January through May 2026, more than 6,000 pregnant women attended prenatal checkups at IRC-supported facilities, while only 1,762 births in the same areas were attended by medical personnel. The IRC followed up with a field investigation. It showed how women in conflict-affected areas navigate pregnancy and childbirth, from traveling to relatives in safer locations to relying on trained community midwives when health centers close. Those findings went on to inform service access, planning and outreach.